From a background session, or from one launched by one of Claude Code's own tools, Auto-memory can be switched off but not switched on. This one-way limit was introduced in version 2.1.285 of Claude Code, and it applies to the Auto-memory control in the `/memory` command.